**A plugin eval target mistaken for an option value**

A plugin name or path meant as the eval target can end up interpreted as a tag, as a tool name, or as the path for JSON output. The cause is ordering: the target was typed after an option that takes such values. In Claude Code v2.1.269 or later, the four options of `claude plugin eval` to watch are `--json`, `--tag`, `--allow-tools`, and `--disallow-tools`. Keep the target in front of all of them:

```bash
claude plugin eval plugins/formatter --json
```